**Counting required fields to pick a Java construction style**

Once the single-value `type` stops being an input in Claude Java SDK v3 (API version `2026-10-21`), the number of remaining required fields decides how a beta class can be built. With zero remaining, an empty builder does the job:

```java
BetaManagedAgentsAlwaysAllowPolicy.builder().build();
```

Such a class has no `of(type)` now, and union overloads that accepted its enum, `ofAlwaysAllow(type)` among them, are removed. With exactly one remaining, a new factory method accepts that value as an alternative to the builder:

```java
BetaManagedAgentsTextBlock.of("Hello Claude!");
```